**New hire here. I've gone through every fix I could find for our Google Cloud project and the Verification Portal still won't link it. Is there a human at Anthropic I can ask?**

Yes, and you have a choice of two contacts. One is your Anthropic account team. The other is Anthropic support, which you can reach by way of https://support.claude.com/en/articles/9015913-how-to-get-support.

Both are available for unsolved verification or linking problems in the Verification Portal, whether the cloud account is a Google Cloud project like yours, an AWS account, or an Azure subscription. Before you write, collect your organization's name, the ID of the account, and the exact message that you received, and put all three in the request.